**Self-hosted sandboxes and memory stores**

Self-hosted sandboxes (beta) are part of Claude Managed Agents on Claude Models on Google Cloud (Anthropic managed), but they come with a limit: memory stores (beta) aren't supported inside them on this platform. Both features are available, though not in combination. A session that relies on a memory store should run in a cloud environment.